**Q: What fields come back in the usage object on the Claude beta Messages API, and which ones need null checks?**

The `BetaUsage` object has twelve fields: `cache_creation`, `cache_creation_input_tokens`, `cache_read_input_tokens`, `fallback_credit`, `inference_geo`, `input_tokens`, `iterations`, `output_tokens`, `output_tokens_details`, `server_tool_use`, `service_tier` and `speed`.

Two of them, `input_tokens` and `output_tokens`, are plain numbers that cannot be null. The other ten are all typed as nullable, including the two cache counters, which are "number or null". A parser for `BetaUsage` can read the input and output token counts directly and should be prepared for null in every other field.